**Why a scheduled prompt waited for Claude to finish**

A prompt scheduled in a Claude Code session doesn't interrupt a response in progress. When its time arrives while Claude is working, it holds until that turn is over, so scheduled prompts land in the gaps between your turns. This comes from how the session scheduler operates: it looks for due tasks once per second and adds them to the queue at low priority.